**Decision guide: which access level to give on a Claude Design prototype**

A Claude Design prototype is a set of screens, each on its own artboard, laid out on a canvas beside a conversation with Claude. Other people can't open it until you share it. The Share control sets who can open the design and which of three access levels each person gets. Anyone you invite needs a Claude account.

| The person needs to | Give them |
|---|---|
| Open the design, inspect elements and try a clickable artboard | Can view |
| Do all of that and leave feedback on specific elements | Can comment |
| Change the screens or add notes on the canvas | Can edit |

**Can view** fits a stakeholder who only has to see and try the feature. A viewer can click any element to read its size, spacing and colors, and can press Play to run a clickable artboard. A viewer can't change anything.

**Can comment** fits a reviewer. It includes everything a viewer can do and adds comments attached to the elements the person clicks.

**Can edit** fits a designer or teammate who will alter the work. Editors change the design directly and add notes on the canvas. An editor who belongs to your organization can also send a comment to Claude as a request.

Several editors don't have to take turns. People with edit access can be on the canvas at the same time, and each one sees the others' changes as they happen.

One limit sits above these choices: on Team and Enterprise plans, an owner of your organization decides whether you can share outside it.